One model family has three versions supported for web automation on both Claude Platform on AWS and Amazon Bedrock (bedrock-runtime), and zero versions listed on Microsoft Foundry (hosted on Azure). The feature in question is the browser use tool, declared in a Messages API request as `browser_toolset_20260801` so that Claude can operate an application-run browser. The family is Claude Fable, and the versions that the first two platforms support are Claude Fable 5, Claude Fable 5.1, and Claude Fable 5.2.